# Handoff note to the next maintainer of our Claude thinking agent

You are inheriting a small Python agent on the Claude API. It calls `claude-opus-5-6` with `thinking={"type": "adaptive", "display": "summarized"}` and looks up shop records through a `get_record` tool. It works as a prototype, and this note covers what to protect and what to finish.

**Keep these three habits**

Every agent with thinking needs them.

1. *Read blocks by type.* Our display code loops over `response.content` like this, and the guard on the first case ignores thinking blocks with empty text:

```python
for block in response.content:
    match block.type:
        case "thinking" if block.thinking:
            print(block.thinking)
        case "tool_use":
            print(block.input)
        case "text":
            print(block.text)
```

2. *Send each response back whole.* We store `response.content` as the assistant message without filtering out its thinking blocks.
3. *Only add to the history.* Nothing in the code changes an earlier entry of `messages`.

**Finish these before production**

The loop currently makes one distinction:

```python
if response.stop_reason != "tool_use":
    break
```

A response that stopped on `max_tokens` takes the same exit as a finished answer. Add handling for that value and for the other stop reasons. The loop is also a `while True` with no ceiling, so set a maximum number of requests for a single turn, which is all the work done for one question.

**An option to weigh first**

You don't have to maintain this loop by hand. The tool runner performs the same cycle of calling Claude, running the tools and returning their results with the thinking blocks intact. Look at it before investing further in our version.